How long can a developer keep reusing a document uploaded for Claude's Messages API? The document lasts beyond the first request that uses it. Its lifetime ends either when someone deletes it or, if an expiry was chosen at upload, when that expiry arrives. With no expiry chosen, deletion is what ends it. This is the retention rule of the Files API.